**Reading the header and Summary of the full claude-api eval viewer**

The claude-api skill's full report builder, `build-report.mjs`, turns a flow directory, `.claude/hillclimb/<flow>/`, into `report.html`. A variant is one version of the app that was run through the eval, and the baseline is the version the others are compared with. Four things in the header and Summary show whether the comparison can be trusted. They apply to the full viewer rather than the lite report.

The variant count in the header comes first. The full viewer recognizes directories called `baseline` or `v<N>` and passes over any other name without a warning. Running the baseline plus one variant and seeing "1 variant" therefore points to a misnamed directory, which is renamed before the report is rebuilt.

Next is the y-axis of the Summary chart, whose ticks should be short numbers that read at a glance. A tick such as `6.838607594936709` is the sign of a missing formatter.

Direction matters as much as legibility. Latency, cost and error rate improve as they fall, and the chart and colour scale should say so. When either implies that higher is better for such a metric, a reader's first impression is the reverse of the truth.

Finally, with more than one variant present, each non-baseline row in the Summary table opens a diff drawer on click. The drawer should hold the variant's diff and the rationale for it. If it opens empty, that variant lacks its `change.md` / `change.patch` files. Every non-baseline row is clicked, since each variant has its own drawer.